**Q: We already store transfer state server-side for our Zoom Video SDK waiting room. My plan is to have the customer's client check for a pending transfer once, as it joins the waiting session. Is that a sensible guard, or am I off track?**

That matches published advice. The partner-built Zoom plugin's Video SDK web troubleshooting guide suggests considering a one-time transfer lookup when the customer joins the waiting session, and calls it a race guard. The race is between the Admit click and the customer's join: the command channel does not replay history, so a transfer message sent before the customer is fully in the waiting session is missed. The guide words the lookup as something to "consider", alongside keeping backend transfer state.